**Q: Can I check and revoke a plugin's shares from code? We use the Anthropic TypeScript SDK for our organization admin scripts.**

You can check them, but the shares resource has no method for revoking one. In the Anthropic TypeScript SDK, `list` is the only method on `client.organization.plugins.shares`:

```ts
const shares = await client.organization.plugins.shares.list(
  pluginID,
  { ...params },
);
```

Give it the plugin's ID and a params object. It sends GET /v1/organizations/plugins/{plugin_id}/shares and returns a `PluginSharesPageCursor` of that plugin's shares. An admin script can report on the shares of each plugin this way, but `client.organization.plugins.shares` offers nothing for adding, editing or removing a share.